**The developer portal gave me a client ID for my MCP server but no secret. Don't I need both for Claude Code?**

You don't, if the server uses a public OAuth client, which is a client that has no secret. Add the server with `--client-id` and omit `--client-secret`:

```bash
claude mcp add --transport http \
  --client-id your-client-id \
  my-server https://mcp.example.com/mcp
```

The `--client-secret` flag is for OAuth apps that were issued a secret. As with Claude Code's other OAuth flags for adding MCP servers, `--client-id` applies only to the HTTP and SSE transports. Once the server is added, run `/mcp` in Claude Code and follow the browser login flow.